Nadia, a Claude organization Owner at a nonprofit, was halfway through linking the donor API's OAuth server when a meeting pulled her away. She had clicked **Register server** and closed the window. Now the address appears in the **Gateways** table with an **Add to bundle** action beside it.

She shouldn't use that action. It would connect the address as a gateway, and the server could then no longer be connected.

Closing Claude Tag's **Connect an authorization server** dialog after registering leaves the audience address registered, and it counts toward the organization's limit of 5 gateways. To continue, she opens **Authorization servers** on the **Federated agent access** page and clicks **Connect an authorization server** again. She enters the same **Token endpoint** and **Issuer URL** and selects the subject check checkbox again, which returns her to the second step.